A platform engineer named Tomás runs a Claude Agent SDK agent on build servers. He wants to stop risky shell commands before they run, keep a record of every file the agent changed, and hear about tools that break.

Three hooks cover this. A hook is a callback that the SDK runs on an agent event, and all three are available in Python and TypeScript:

- `PreToolUse` fires on a tool call request and can block or modify the call. It suits blocking dangerous shell commands.
- `PostToolUse` fires when a tool call succeeds. It suits logging file changes to an audit trail.
- `PostToolUseFailure` fires on tool execution failure. It suits handling or logging tool errors.

Tomás registers one callback per event in the `hooks` option. Because `PostToolUse` fires on success, his error reporting belongs in `PostToolUseFailure`. To block a command, his `PreToolUse` callback returns `permissionDecision: "deny"` inside `hookSpecificOutput`.